A Sentry OAuth grant can stop working after a run of successful fixes, because someone revoked it or because the Sentry session it depended on lapsed. Refreshing the token then fails. Running `ant beta:vaults:credentials mcp-oauth-validate` reveals the failing step, and `npm run sentry-login` repairs the credential. In the Sentry autofix quickstart for Claude Managed Agents (`anthropics/claude-quickstarts`), the visible sign of this failed refresh is `mcp_authentication_failed_error` on a setup that previously worked.